Half of working Americans are employed at small businesses, and they are the hardest to reach, according to Bulbul Gupta, speaking with Anthropic in June 2026. She noted that small businesses have no big teams or HR resources and that much economic mobility work is aimed at medium and larger companies. Economic mobility through a good quality job, for largely lower- and moderate-income owners and their workers, is the aim of the affordable capital and mentorship offered by the lender Gupta leads as CEO and President, Pacific Community Ventures.